**Q: What does Windsor.ai for Search Ads connect to?**

The plugin includes one connector, named Windsor Search Ads, and that connector connects to `mcp.windsor.ai`. The plugin's listing in the Claude marketplace shows it under "What's included," alongside the plugin's skills, slash commands and agent. Windsor.ai for Search Ads is made by Windsor.ai, and it lets you report on and manage search ads in Google Ads, Microsoft Ads (Bing Ads) and Yahoo! JAPAN Ads from Claude through Windsor.ai. If you need to recognize the plugin's connector by name or by host, look for Windsor Search Ads and `mcp.windsor.ai`.